The amendment-history skill in Anthropic's claude-for-legal commercial-legal plugin works in two modes. Mode 1 is a summary of all changes and runs when no specific provision is mentioned; its trigger phrases include "what changed", "summarize amendments" and "what does this contract look like now". Mode 2 is a provision trace and runs when a specific clause or topic is named, with triggers such as "where's the [clause]", "how did [term] change" and "find the indemnity".